**I'm new to this, so bear with me. Apart from deals and reports, what else can Claude pull through the Yardi Deal Manager plugin? I'm mostly hoping for something that puts proposals side by side.**

The Yardi Deal Manager plugin for Claude has two proposal tools, and one of them is named for comparison: `dm_proposals_get_proposal_comparison`. The other is `dm_proposals_get_proposals`. Three more tools round out the list outside deals and reports, giving five in total:

```
dm_proposals_get_proposals
dm_proposals_get_proposal_comparison
dm_tenant_get_tenants
dm_pendingtask_get_pending_tasks
dm_object_get_object_detail
```

As the names indicate, `dm_tenant_get_tenants` relates to tenants, `dm_pendingtask_get_pending_tasks` relates to pending tasks, and `dm_object_get_object_detail` relates to the detail of an object. These five sit alongside the plugin's six deal tools and three reporting tools.